**Microsoft 365 in GCC High or DoD with Claude Desktop**

*Our tenant is in GCC High. I've heard connecting Claude Desktop to Microsoft 365 there always means a special arrangement with Anthropic. True? We're on third-party inference.*

Only for one of the two connectors. The local connector, built into the desktop app, has support for US Government clouds built in; for GCC High and DoD you set `azureCloud` in its configuration. The remote connector, hosted by Anthropic, is the one that needs special handling: US Government clouds require a separate connector deployment, which you arrange by contacting your Anthropic representative. For a GCC High tenant, the local connector with `azureCloud` set avoids that separate deployment.